Pluto, an example company in Claude Academy's course on deploying Claude Enterprise, shows how a review can replace a cap increase. In month two its Platform group hit its spend cap and requested more. The review found that most of the spend came from the most capable model running routine pull-request summaries. Pluto lowered the default model on the Engineering role, which Platform's members hold, and kept the cap where it was. Platform finished the following month under its cap while doing the same volume of work.